**`succeeded` and `length`: ordinary values with an extra meaning**

A batch result typed `succeeded` looks like good news, and a `finish_reason` of `length` from OpenAI SDK compatibility looks like a response that ran into the token limit. With Claude structured outputs, either one can also describe a response that failed to match its schema. These are the values those two interfaces give in the case that models later than Claude 5.5 otherwise report as `stop_reason: "schema_enforcement_failed"`.